**Billing date of a Claude Pro, Max, or Ultra subscription**

The billing date is the date on which you are charged for a Claude subscription. For Pro, Max, and Ultra plans purchased on the web, there is no direct way to change it. A workaround exists: unsubscribe from the current plan, then resubscribe on the date you prefer. Resubscribing establishes a new monthly billing cycle on that different date.